**Three ways of looking at a round**

When a Claude-powered app is improved by eval hill-climbing, each variant (`baseline/`, `v1/`, `v2/` and so on) leaves records that answer different questions. Three of them are easy to confuse.

The first is `summary.json`, a header that labels a variant in the report. Despite its name it holds no aggregate statistics, because the report recomputes those from the per-case rows in `results.jsonl`. All of its fields are optional. `target` names the kind of thing that changed and takes one of four values: `"system_prompt"`, `"skill"`, `"tools"` or `"code"`.

```json
{ "description": "Enable web_search tool",
  "target": "system_prompt",
  "suspicious": "val lift not replicated on a second seed" }
```

The second is `trajectory/scores.tsv`, which spans rounds. A row is a case, a column is a round, and a cell is that case's mean score on the primary metric. The runner does not write it. The full and lite report builders produce it identically from the `results.jsonl` files, which keeps it from drifting away from them.

The third is the trace. `traces/<id>_rep<k>.json` stores one repetition's conversation verbatim as a list of turns with `role` and `content`, plus optional `thinking` and `name`. The role is `system`, `user`, `assistant`, `tool_call` or `tool_result`.

```json
[ {"role": "user", "content": "..."},
  {"role": "tool_call", "name": "web_search", "content": "..."},
  {"role": "tool_result", "content": "..."},
  {"role": "assistant", "content": "...", "thinking": "..."} ]
```

Traces are what the analyzer, the step that proposes the next change, reads between rounds. Because every round keeps a file per repetition, it can diff `baseline/traces/case_17_rep0.json` against `v2/traces/case_17_rep0.json` and see exactly which behavior changed.